How deeply Claude Opus 5.5, Claude Sonnet 5.6 or Claude Opus 5.6 thinks can be adjusted, though not with a token budget, which earns a 400. Left alone, each of these models works at `medium`, whereas Claude Opus 5 starts from `high`. A PHP developer who wants a level other than the default changes the effort setting, which the Anthropic PHP SDK takes in the `outputConfig:` argument.